To let a Claude Managed Agents agent launch background runs in which many agents work in phases, add the following to the agent's configuration:

```
multiagent: {type: "multiagent_20261001", workflows: {type: "enabled"}}
```

Two type values appear here. The outer one, `multiagent_20261001`, belongs to the multi-agent object, while the inner one, `enabled`, switches the workflow capability on. The feature enabled by this configuration is called dynamic workflows.